A city's pothole-reporting line sorts resident messages with Claude Haiku 5.5 and writes crew summaries with Claude Sonnet 5. The developer wants both steps to get guidance on confusing reports and would rather not bring in a third model.

The advisor tool fits: on the Messages API, in beta with the header `advisor-tool-2026-03-01`, an executor model consults an advisor model while it generates. Claude Haiku 5.5 and Claude Sonnet 5 may each advise the other, and each may advise itself. One definition therefore works for both steps:

```json
{"type": "advisor_20260301", "name": "advisor", "model": "claude-sonnet-5"}
```

Should a different advisor be wanted later, both executors also accept Mythos and Fable 5.2, 5.1 and 5, Opus 5.6, 5.5, 5, 4.8 and 4.7, and Sonnet 5.6 and 5.5. Neither accepts `claude-opus-4-6` or `claude-sonnet-4-6`, which trigger a `400 invalid_request_error`.